"March came in at USD 4,150 net — your best month yet, up 34% from February." With that sentence, a sample monthly profit-and-loss summary for Cascade Candle Co. begins, and no introduction comes before it. Leading with the headline number and skipping any preamble is one mark of a good monthly narrative, according to the worked P&L example that Anthropic includes in the month-end-prep skill of its Small Business plugin.